Social studies standards are state-specific, so a lesson plan cannot be grounded without knowing the state. For that reason Anthropic's `k12-lesson-plan-creation` skill marks the state as a required input and instructs Claude to ask when the teacher has not named it and it cannot be inferred. The same up-front check covers the topic or era and the grade band, one of K–2, 3–5, 6–8 or 9–12. A compelling question and a focus skill or specific standard, for example causation, are optional.